Diego's serializer for a price-monitoring agent always writes `[]` for any list with nothing in it. That habit is wrong for one field in the Claude API's beta Messages endpoint. The `browser_state` block, which describes the caller's browser in a non-error `tool_result` answering a browser toolset member call, has an optional `state_changes` array. It reports what happened during the call: tabs opened, and downloads that started, completed, or failed or were cancelled. When the array is sent, it must hold between 1 and 200 items. A call with nothing to report is expressed by omitting `state_changes` entirely, never by sending an empty list. Diego adds a check that drops the key whenever his list of changes is empty. The sibling `tabs` array follows a different rule and may be empty.